On a long flight without internet, a developer is upgrading the Claude integration in a board-game rules helper. He has to write a requirement for version 1 of the Python client but cannot look up which releases are published.

The fallback for the `anthropic` Python SDK is the version specifier `>=1,<2`:

```text
anthropic>=1,<2
```

This range keeps the package on the 1.x major version. The upper bound matters because 1.x sends Claude API version `2023-06-01`, while 2.x sends `2026-10-21` and is reached through a separate migration.

He lists the pin as unverified in his upgrade report. Once he is back online, `pip index versions anthropic` lets him confirm that a 1.x release is published and identify the newest one.